# Worked example: tracing a failed turn through a browser agent

This trace follows a Python agent built on the beta browser toolset in Anthropic's SDK, with a hand-written loop in place of the tool runner.

**The driver.** `MyBrowser` subclasses `BetaAbstractBrowserToolset20260801` and implements three actions: `navigate`, `screenshot` and `left_click`. It also implements `_browser_state` (`browserState` in TypeScript), the state report that no driver can omit. Beneath it is `backend`, a wrapper that you write around an automation library such as Playwright. The instance is named `browser`.

**Request 1.** The loop calls `client.beta.messages.create` and stores `response.content` as an assistant message. Suppose the response holds three toolset calls: `navigate`, `left_click`, `screenshot`.

1. `browser.tool_result(call)` runs `navigate`, which succeeds. Its result is collected.
2. `left_click` runs and returns a result with `is_error` true. That result is collected too, and the turn is marked as failed.
3. `screenshot` never reaches the driver, because the browser use tool requires stopping at the first failure. The loop constructs its answer:

```python
{
    "type": "tool_result",
    "tool_use_id": call.id,
    "toolset_name": call.toolset_name,
    "content": "Not executed: an earlier action in this turn failed.",
    "is_error": True,
}
```

Three calls produce three results: one success, one real error and one skip notice. They go into a single user message:

```python
messages.append({"role": "user", "content": results})
```

**Request 2 onward.** The loop sends the extended history and resets its failure flag, so the new turn's calls can run. It ends when a response contains no toolset calls. With `MAX_TURNS = 10` and `for _ in range(MAX_TURNS):`, it also ends after the tenth request.